When a Kensho Grounding query comes back empty during research for an earnings preview, two responses are allowed: try the query again in different words, or write "data not available" in the report. Falling back to web search is never one of them, and a slow or unavailable Kensho does not change that. Tools such as `WebSearch`, `WebFetch`, `web_search`, `brave_search` and `google_search` stay off limits, as do browsers, URL fetchers and scrapers. These instructions to Claude come from `earnings-preview-single`, a skill in the S&P Global plugin.